Each time a worker machine stumbles on a job, the developer at a ceramic-tile factory throws the agent's session away and starts a new one by hand. The quality-report agent runs on the factory's own hardware, and the latest stumble was a failure to mount its memory store.

Claude Managed Agents (beta) has a simpler retry for self-hosted environments, where the developer's own worker claims work items. When the worker fails the item it claimed, the session sits `idle`. Sending `user.interrupt` to that session re-queues the work, and the next worker claim tries it again. With the Python SDK:

```python
client.beta.sessions.events.send(
    session.id,
    events=[{"type": "user.interrupt"}],
)
```

This is an exception specific to a failed work item on a self-hosted environment. Ordinarily, an interrupt against a thread idle with `end_turn` or `budget_reached` does nothing.